**Q: I've always thought a tool error only needs to signal that the call failed. Is there any reason to put more in it when Claude is the caller?**

Agent feedback in the Claude Cookbook "Tool evaluation" sample report (September 2025; the recipe's Python agent loop sets the model to `claude-sonnet-4-6`) asked for more than a failure signal. It recommended that a tool's error messages explain why an operation failed and suggest alternatives. The recommendation came from the mortgage payment task, where the example calculator tool rejected `^` and lacked `round()`, `int()` and `math.floor()`. Feedback on the pH task made a similar point: the errors indicated missing functions but gave no alternatives or guidance on supported syntax. In the quadratic task, the agent did find the error messages helpful for identifying its syntax issues.